**The helper that went missing after a copy**

Luis copied his team's Claude Code review helper into a new subfolder, rewrote its instructions for frontend work, and forgot one line at the top. Now only one of the two versions ever responds.

The forgotten line is `name`. These helpers are subagents, each identified by the `name` field in its frontmatter. When two files under the same `.claude/agents/` directory declare an identical name, Claude Code loads just one of them, even if they sit in different subfolders. Names should be unique across subfolders, so Luis gives the frontend copy a name of its own.

To catch other collisions, he runs `/doctor`, the setup checkup in Claude Code. It reports files in the same directory that share a name, and it proposes renaming or removing all but one.